**You asked Claude Code for teammates and may have received subagents**

Seeing workers appear below the prompt after a request for parallel help in Claude Code leaves one question open: are they teammates or subagents? Claude occasionally chooses subagents rather than building a team, and both kinds are displayed in the same agent panel. The remedy is to repeat the request and state explicitly that you want an agent team, the experimental feature where a lead coordinates independent teammates.